After a client meeting, an advisor can turn the transcript or another meeting artifact into a CRM note, action items and opportunities, then review all of them at once. Only the approved items get written, and an offer to file the record follows. If a research piece is named, its link is attached. Claude for Financial Advisors, Anthropic's Claude Cowork plugin, calls this skill `/post-meeting`.